**Renaming an RBAC Group in Claude Enterprise through the API**

Renaming an RBAC Group (a Claude Enterprise group of users) through the Claude Platform Organization API depends on where the group came from. If an identity provider provisioned it, its source type is `"scim"` and the API cannot modify it. For a group outside that restriction, the name is changed with `POST /v1/organizations/rbac_groups/{rbac_group_id}`, the endpoint called Update RBAC Group.